**Worked Example: Tightening a Resolution That Approves an Agreement**

Suppose a first attempt at a board consent says only "Approved the transaction" and leaves signing to "officers". The drafting notes of the `/written-consent` skill, in the corporate-legal plugin of Anthropic's claude-for-legal repository, would change it in three moves.

**Identify the instrument.** The skill treats that phrase as not useful, since vague resolutions cause problems in due diligence. Its model replacement reads: "Approved the Asset Purchase Agreement dated [date] between [Buyer] and [Company], substantially in the form attached hereto as Exhibit A". An asset purchase is also a major one-off action, for which the skill recommends outside counsel review.

**Attach the document.** The reference to Exhibit A reflects another note: a document being approved is attached as an exhibit and cited in the resolution.

**Name the signer.** If one particular officer needs authority to sign this agreement, the resolution names that officer.

The template also carries two standard clauses. One gives the officers general authority to carry out the resolutions, and the other ratifies steps that officers have already taken:

```
RESOLVED FURTHER, that the officers of the Company are, and each of them
hereby is, authorized and directed, in the name and on behalf of the Company,
to take all actions and to execute and deliver all documents, instruments,
certificates and agreements as such officers may deem necessary or appropriate
to carry out the intent and purposes of the foregoing resolutions; and

RESOLVED FURTHER, that any actions previously taken by any officer of the
Company in connection with the foregoing are hereby ratified, confirmed and
approved in all respects.
```

These clauses refer to the officers as a group, while the template's preceding "RESOLVED FURTHER" slot is where specific officers authorized to sign documents can be listed.